A hobbyist converting Zoom video frames by hand sees scrambled colors in his Windows window, with red and blue swapped. He has checked the color formula twice and suspects how he reads and writes the buffers.

The YUV420-to-RGB conversion in the `video-sdk/windows` skill of the partner-built Zoom plugin (anthropics/knowledge-work-plugins), written for the Zoom Video SDK for Windows, uses two different indexes. The Y (luma) buffer is read at `y * width + x`. The U and V buffers share one index that halves both coordinates and the width.

```cpp
int yIndex = y * width + x;
int uvIndex = (y / 2) * (width / 2) + (x / 2);

rgbBuffer[yIndex * 3 + 0] = (unsigned char)B;
rgbBuffer[yIndex * 3 + 1] = (unsigned char)G;
rgbBuffer[yIndex * 3 + 2] = (unsigned char)R;
```

Each output pixel takes three bytes, stored in BGR order for Windows: blue first, then green, then red. He should compare his indexes and byte order against these lines.